**Publishing or exporting a flow in Zoom Contact Center**

Publishing a flow through the Zoom Contact Center API uses the PUT method, which sets it apart from editing a flow with PATCH. The request goes to `/contact_center/flows/{flowId}/publish`, and the operation is called `PublishFlow`. Exporting a flow is a GET to `/contact_center/flows/{flowId}/export`, which carries the name `ExportFlow`. Written out with the base URL from the Zoom plugin's endpoint inventory, the two requests read:

```
PUT https://api.zoom.us/v2/contact_center/flows/{flowId}/publish
GET https://api.zoom.us/v2/contact_center/flows/{flowId}/export
```